The hiring-screener skill in Anthropic's Small Business plugin handles an offer letter in one of two ways. With DocuSign connected, it routes the letter for signature; without it, Claude produces DOCX and PDF versions and the business owner sends them. In both cases the owner approves the exact document and the recipient before it goes anywhere. Claude is also told not to send an offer until the owner has confirmed the numbers in it, since an offer letter is a commitment and a wrong rate in writing is hard to walk back.